**Multi-seller shopping agent on commerce-agents: how does the shopper see who's selling, and whose return policy applies?**

The commerce-merchant-operations skill in Anthropic's anthropics/commerce-agents repository covers both points in its marketplace rules. In a shopping deployment, the seller is treated as a search dimension, carried in `SearchFilters.attributes`, and the components show it. For policies, the results of `search_policies` state whose terms they are whenever the platform's terms and the seller's terms differ. Seller identity therefore reaches the shopper through search attributes and policy results. It does not come from a label on the fence, the wrapper around seller content, since all sellers' content passes through one fence with no per-seller label.